**Do I need a delay or retry loop after a Claude user profile webhook arrives, to let the profile catch up?**

Waiting for the profile to catch up isn't necessary. Anthropic sends a user profile event only once the change is visible on the profile. When you call `GET /v1/user_profiles/{id}` in response, you see the change that the event reports, or a newer one.

For instance, after `user_profile.enforcement_action_resolved`, the action that ended has already left `enforcement_actions`, the profile's list of open restrictions and bans. The "newer one" case matters as well: the profile may have moved on since the event, so act on what you retrieve.

These events are part of the organization webhooks beta on the Claude API, and their delivery isn't live.